**From an answered ping to `100% packet loss`**

Getting a reply when one self-hosted Claude Managed Agents sandbox pod pings another means that sandbox code can send data out in pings. The remedy is applied on the Kubernetes nodes: every sandbox node drops echo requests for both IP versions, now and at each boot. Confirm the fix by repeating the ping until it reports `100% packet loss`. The two commands are below; change `veth+` to fit the pod interfaces that `ip link` shows on the node.

```bash
iptables -w -t mangle -I PREROUTING 1 -i veth+ -p icmp --icmp-type echo-request -j DROP
ip6tables -w -t mangle -I PREROUTING 1 -i veth+ -p ipv6-icmp --icmpv6-type echo-request -j DROP
```